A radio producer congratulates her developer because the number on the dashboard for their news-headline shortener went up. The number counts dropped facts per headline, so the latest variant had actually become worse.

Claude's eval and hillclimb workflow, which grades test cases and compares variants over rounds, has a default that prevents this reading. Any hand-written page (one beyond the generated `report.html`) that shows a score says two things about it at the top: what the score measures and which way is better. The developer adds a line such as "Score: facts dropped per headline; lower is better."

That line sits with the rest of the opening block, which gives the flow, cases x reps, grader and model (whichever exist yet), the build time, and one plain sentence on what the page shows.